Featuring, on a company's Explore page in Claude, places the most useful artifacts at the top of the page, such as the ones new hires should see first. Artifacts are things made by describing them to Claude, and users can ask an admin to feature them. Owners, admins and people they choose can feature work that its creator didn't add, unless the creator turned off "Show on Explore."